Per-turn grading, in a multi-turn eval of a Claude app, scores each assistant turn independently. Its pitfall is that a turn can look fine on its own while being downstream of an earlier wrong turn. The grader then calls that turn good although the conversation is not. For this reason the default is to grade the conversation outcome, with per-turn grading used only on explicit request.